**A colleague just triggered a connector tool through our Claude Enterprise MCP tunnel. How do I see that call on my side?**

Search the proxy's log for `request completed` within 2 minutes of the call. For Helm, replacing `mcp-tunnel` if you use another install name:

```bash
kubectl -n mcp-tunnel logs -l app.kubernetes.io/component=gateway \
  -c mcp-proxy --prefix --tail=-1 --since=2m | grep "request completed"
```

For Docker Compose, in the install's deployment directory:

```bash
docker compose logs --since 2m mcp-proxy | grep "request completed"
```

Pick out the line whose `request_host` is the connector's hostname. With a research preview tunnel in claude.ai, these commands apply only on release 3.0.0 or later.